"Standardization over innovation" is the Model Context Protocol (MCP) design principle of standardizing patterns that have already proven valuable. MCP looks for conventions that work across multiple implementations and codifies them, rather than inventing new paradigms and hoping they will be adopted. For a new pattern, the best place to try it first is an MCP extension.